**`inject(headers)`: trace context for Claude API calls made outside the Anthropic Ruby SDK**

`inject`, called on the OpenTelemetry `TraceContext` text map propagator, takes the request headers as its argument and adds the trace context of the active span to them. Trace context is the information that ties a request to the trace it belongs to. Ruby code uses this call when it reaches the Claude API over raw HTTP or through another client, and it connects the API spans to the application's own traces.

```ruby
OpenTelemetry::Trace::Propagation::TraceContext.text_map_propagator.inject(headers)
```